Sign-in to Claude for Microsoft 365, the early access Office add-in in Claude for Government, takes place in the user's default web browser, not in the add-in's pane. Browsers on each device must reach three destinations: the agency's Claude for Government host, the Claude for Government sign-in service, and the agency's identity provider. The sign-in service is a separate host that the Anthropic representative provides. Claude Desktop sign-in needs these same hosts.